**Troubleshooting parallel Claude Code sessions**

These entries cover problems that arise when one engineer runs several Claude Code instances, each on its own task.

**Sessions collide on the same files.** Isolation comes from Git worktrees, so confirm that the project is a Git repository and that every parallel task has a worktree. A worktree is a separate checkout on a branch of its own. Start each session in a different terminal, for instance `claude --worktree feature-auth` in one and `claude --worktree fix-rate-limit` in the other.

**Sessions sit idle at approval prompts.** The permission settings have not been tuned. Adjust them so that commands your organization considers safe do not hold a session up.

**A session received a message but lacks the background.** Claude can message another session, for example about a change that affects its work. What arrives is the text Claude wrote and nothing more. Neither the sender's conversation history nor its files travel with the message, so any background has to be in the wording itself.

**Every session needs constant attention.** Check two things. CLAUDE.md is the prerequisite for parallel work, since all sessions read that file, so make sure it exists. Then see whether the sessions have a feedback loop. When a session can verify its own work, the engineer has less supervising to do.

**Review is falling behind.** You have reached or passed the practical ceiling, which is the number of streams one person can review properly. Two or three sessions is a reasonable place to begin, and further ones should be added only when review is keeping up.